**Can the Claude mobile app send work to the Claude Code CLI?**

It can, through a feature called Remote Control. Using Remote Control on mobile, you send coding tasks from your phone to the Claude Code CLI, the command-line version of Claude Code, and you can access your local dev environment or files. That means a coding task can be kicked off from the phone while still reaching your local development setup. Remote Control is different from pairing the mobile and desktop apps to share a task with Claude Cowork, because its destination is the CLI. Claude Code is available on the Pro, Max, Ultra, Team, and Enterprise plans.